Moving-company quotes start from customer emails, and a Java developer has been begging Claude in the prompt to "reply only in JSON". Structured outputs on the Claude API do this properly: the response follows a JSON schema attached to the request. To send a raw schema from the Claude Java SDK, start with `JsonOutputFormat.Schema.builder()` and add each top-level keyword using `.putAdditionalProperty(...)` with a `JsonValue.from(...)` value. Wrap the schema in a `JsonOutputFormat`, wrap that in an `OutputConfig`, and set it through `.outputConfig(...)`.

```java
Map<String, Object> properties = new LinkedHashMap<>();
properties.put("destination", Map.of("type", "string"));
properties.put("needs_packing", Map.of("type", "boolean"));

JsonOutputFormat.Schema schema = JsonOutputFormat.Schema.builder()
    .putAdditionalProperty("type", JsonValue.from("object"))
    .putAdditionalProperty("properties", JsonValue.from(properties))
    .putAdditionalProperty("required", JsonValue.from(List.of("destination", "needs_packing")))
    .putAdditionalProperty("additionalProperties", JsonValue.from(false))
    .build();

OutputConfig outputConfig = OutputConfig.builder()
    .format(JsonOutputFormat.builder().schema(schema).build())
    .build();

MessageCreateParams createParams = MessageCreateParams.builder()
    .model(Model.CLAUDE_OPUS_5_6)
    .maxTokens(1024)
    .outputConfig(outputConfig)
    .addUserMessage("Extract the details: We're moving to Leeds and need help packing.")
    .build();
```

Any nested object also needs `additionalProperties` set to `false`.